Pro, Max, and Ultra subscribers were first in line, with Team and Free plans to come after them, in the order Anthropic gave for bringing Cowork's capabilities to any Claude conversation. The first stage was to cover web, desktop, and mobile and to take place over the weeks after the announcement. Anthropic set out this schedule in the changelog entry titled "Claude Cowork and chat are now one Claude."